**Single-machine setup of Claude Desktop on 3P**

Single-machine setup configures one device directly inside the app for Claude Desktop on third-party (3P), the standard Claude Desktop app with a configuration that activates third-party inference mode. It suits an evaluation, a pilot, or an organization that doesn't use MDM. After the configuration works on that machine, it is rolled out to the fleet with the chosen delivery model: the Enterprise Admin Console, an MDM profile, or a bootstrap server. On the MDM path, the tested configuration can be exported as the profile to deploy.